**Q: Where do blocked requests get logged in openshell-policy, and do they affect the policy?**

The openshell-policy reference (anthropics/claude-quickstarts) writes denied decisions to `state/denied/<profile>/<session>.jsonl`, each with its session, profile and agent. It keeps them because the OpenShell gateway's own copy is an in-memory buffer, lost when the gateway restarts or the sandbox is deleted, and an agent can push its denials out of it with other traffic. The lines are a record for people and never evidence. They sit outside `state/ocsf`, so `promote` and `shrink`, the steps that turn observed use into policy changes, cannot read them. Each is stored unparsed as one JSON string, and the text should be read as partly the agent's. Filesystem denials are absent because OpenShell does not log them.